# Questions from new organization owners in Claude for Government

An owner manages one organization inside a tenant, which is the agency's Claude for Government deployment. These are common first questions.

**Do I manage my organization in Claude Desktop?**
No. Claude Desktop and the other Claude apps are where members use Claude. Owners work in the web portal, a separate site that runs in a browser.

**How do I get into the portal?**
Open your agency's Claude for Government address followed by `/gateway`. Type your work email and select **Continue**, which takes you to the sign-in page your agency normally uses. A system-use notification appears after sign-in, and you acknowledge it.

**Can people begin at our identity provider instead?**
Sign-in has to originate in a Claude app or the web portal. The app or portal then passes the person to the identity provider.

**Where do I see who has which role?**
In the admin view, look under **People** and open **Users**. Each member is listed there with a role and a seat tier.

**A member says they cannot use Claude. Where do I look first?**
Open **Readiness**, found under **Settings** in the admin view. It shows what is blocking members from using Claude.

**Where is my own usage?**
It is in the account view, along with your account and sessions. The footer link for it reads **Switch to user view**, and **Switch to admin view** returns you to your organization.

**Why does a colleague have a third link in the footer?**
Tenant administrators also get **Switch to tenant view**, which opens the view for the tenant.